Fever Event Discovery provides details about events as well as a way to find them. Its Claude marketplace listing says those details include schedules, venues, ratings, and pricing. The plugin can be added to Claude and covers live entertainment experiences worldwide through Fever, among them concerts, shows, festivals and immersive experiences.